**Do I need a lookup table to map preview IDs to the final message ID in Claude Managed Agents? I figured the final message gets a fresh one.**

No mapping is needed, because the final message doesn't get a new ID. In Claude Managed Agents (beta) previews, `event_start.event.id`, every `event_delta.event_id`, and the `id` of the buffered `agent.message` are always the same value:

```text
event_start     {"event": {"type": "agent.message", "id": "sevt_01abc..."}}
event_delta     {"event_id": "sevt_01abc...", "delta": {"type": "content_delta", "index": 0, "content": {"type": "text", "text": "..."}}}
...
agent.message   {"id": "sevt_01abc...", "content": [...]}
```

Here `event_start` announces the message, `event_delta` carries a text fragment, and `agent.message` is the complete record. Only the field's location changes, so one key serves all three.